Imagine an MCP tunnel (Claude Platform, research preview) created in a team's own workspace, not in the organization's default one. A federation rule with the right subject, audience and `workspace:manage_tunnels` scope is not the whole setup for the Helm chart in that case. The rule's service account also needs to be added to the workspace that holds the tunnel, since service account workspace memberships are the basis on which the Tunnels API authorizes requests.